If the process hosting a Claude API agent restarts, or a new session begins, neither context editing nor compaction carries state forward, since both act only inside a session. A migration agent that must remember which tables it has finished needs something that persists. The answer is to have Claude write that state to files in a directory and read them back later. That pattern is called memory, and the directory is the memory directory.